A father hears that his son's class will start using AI and worries that the boy will let a machine do his homework and stop thinking for himself.

MagicSchool, the Claude-powered AI copilot for educators and students, addresses this concern by helping teachers build responsible AI experiences for their students. As Anthropic's case study describes it, students don't turn to MagicSchool to do their thinking for them. They use it to get early feedback on their assignments, or to generate images and thought partnership that add depth to their work.

All of this happens under the guidance of their teachers. The case study calls these limits guardrails and says they help kids build AI habits grounded in integrity. For the father, that means the assignment remains his son's work, with the AI responding to it or adding depth.